**What to do when the long-chat summary comes back empty**

An IT help desk bot hits its token trigger during a long troubleshooting session. It runs on a Claude API message thread with threshold compaction (beta, the `compact_20260112` edit), so the developer expects a summary in the `compaction` block. The block's `content` is `null`, and the employee is still waiting.

Three recovery paths exist:

1. Send the same request again, so the API makes another summary call. For a continue request, which extends an existing thread, keep the same `previous_message_id`.
2. Write your own summary. With async tools, avoid this while a tool call is still running.
3. Send the full conversation without `thread`. That request accepts `instructions` in the edit, which a thread request does not.

Starting a new thread from the empty block is not an option, because that thread would hold none of the session.